# Leaving work running in Claude Code: restarts, failures and alerts

Long tasks raise three questions: does the work survive an interruption, does it keep what it needs when you step away, and how do you learn the result? Claude Code 2.1.353, dated December 18, 2026, touched each one.

On surviving interruptions, the release improved workflows. In cloud sessions and Remote Control sessions, a workflow can continue by itself after a restart. When a workflow is resumed, it no longer reruns agents that had finished out of order.

On stepping away, `/background` gained a check. If a sandboxed command is running and would lose its network access, `/background` asks first.

On learning the result, two kinds of notification changed:

- **Scheduled tasks in Claude Code on the web.** You can also be told when a run starts and then fails. Failures from usage limits are the exception. The alert usually arrives once until a run works again, so a quiet stretch after one failure notice does not show that the task has recovered.
- **Desktop notifications.** On most claude.ai accounts, they began to carry the session's name along with the opening of Claude's reply, which helps tell several sessions apart. If you would rather not see that text, go to `/config` and turn off "Show previews in local notifications".